The Zoom plugin for Claude, a partner-built plugin in anthropics/knowledge-work-plugins, has an SDK logs and troubleshooting reference that links Zoom's two official log retrieval guides. The Video SDK guide is at https://developers.zoom.us/blog/vsdk-log-retrieval-instructions/ and the Meeting SDK guide is at https://developers.zoom.us/blog/msdk-log-retrieval-instructions/. A note addressed to LLMs and agents covers broken links: if the URLs return 404 or have moved, the agent should perform a web search for "zoom sdk log retrieval instructions" to find the current documentation.